Twelve coders at a medical billing firm share a Claude Team plan, and several have asked the firm's organization Owner to let Claude look up Medicare policies for them. She wants to add the capability at the organization level.

The feature she needs is the CMS Coverage connector, which gives Claude access to the CMS Medicare Coverage Database for Medicare Part B policies (not Part A inpatient coverage or Part D formularies). On Team and Enterprise plans, an organization Owner sets it up in four steps:

1. Navigate to Admin settings > Connectors.
2. Click "Browse connectors".
3. Click "CMS Coverage".
4. Click "Add to your team".

The server may return data governed by third-party license agreements, and connecting to it means agreeing to abide by those that apply.